**Q: Reviewing a teammate's Zoom callback. It pulls `code` from the query and calls `exchangeCodeForToken(code)`, nothing else. I think that's a security bug. Am I right?**

You are. The OAuth state-parameter page in the Zoom plugin for Claude, a partner-built plugin in anthropics/knowledge-work-plugins, lists not verifying state as a common mistake. It marks a callback that reads only `code` and exchanges it for a token as wrong. The `state` parameter is what prevents Cross-Site Request Forgery (CSRF), so the correct handler compares it with the session's copy and responds with a 403 before any exchange:

```javascript
app.get('/callback', async (req, res) => {
  const { code, state } = req.query;

  if (state !== req.session.oauthState) {
    return res.status(403).send('CSRF detected');
  }

  await exchangeCodeForToken(code);
});
```